**Q: We'll have a flood of agent-generated changes, and many will get flagged. How do we decide which get close review, and what about flags that keep coming back?**

Anthropic's guide "How to prepare for AI-driven code modernization projects" (September 2026) has a rule for each, both part of the promotion policy, the tiered review path agreed in advance. For review depth, tier changes by blast radius and agent confidence. Use your organization's own change or risk classification if it has one, and keep full human review for critical paths. For repeats, group and analyze flagged changes over time. When the same kind of flag recurs, fix its cause in the agentic workflow or in the certificate (the conditions every change must meet) rather than reviewing each instance.